**Q: I help administer our Claude Enterprise org, so I figured I could make an Admin API key myself. Also, do I need separate keys for analytics and spend limits?**

Only the Primary Owner of your Claude Enterprise parent organization can create these keys. That person signs in, opens Organization settings > API, finds the Keys section, names the new key and selects its scopes (the permissions it carries).

Separate keys aren't necessary: scopes from different APIs, such as `read:analytics` and `read:spend_limits`, can be combined on a single key. The secret starts with `sk-ant-api01-` and is shown in full only once, so it should be copied into your secrets manager right away. The Claude Enterprise Admin API is in public beta for Enterprise organizations with usage credits enabled.